"OG for Google Ads: Manage, Audit & Report", a Claude marketplace plugin for managing a live Google Ads account, has two stated behaviors for the changes it makes. Its listing puts them in one sentence: "New campaigns start paused, and account changes show a preview first." A campaign created through the plugin therefore begins in a paused state, and a change to the account is previewed before it is made.